A strftime pattern in Claude Code's `timeFormat` setting (v2.1.257 or later) becomes the entire timestamp in the transcript viewer. A pattern with only hours and minutes therefore shows no date there, and you add date directives when you want one. The pattern below puts the date in front of the clock, so both the turn duration message and the transcript viewer show times such as `2026-09-01 18:05`. Patterns go in a settings file, because `/config` offers only presets.

```json
{
  "timeFormat": "%Y-%m-%d %H:%M"
}
```